**An empty menu after hand-editing settings**

Ben, a hobbyist building a home automation app, created `settings.json` in his project's top folder. He added a command for Claude Code to run after edits, left himself a comment above it, and ended the last item with a comma. Typing `/hooks` shows nothing configured.

The command is a hook, a user-defined shell command that Claude Code reads from the `hooks` block of a settings file. When `/hooks` shows no hooks configured, two checks apply, and Ben's file fails both.

First, the JSON must be valid. Trailing commas and comments aren't allowed, so he removes both.

Second, the file must be in the correct location:

- `.claude/settings.json` for project hooks
- `~/.claude/settings.json` for global hooks

His hook is for this project only, so he moves the file to `.claude/settings.json` and runs `/hooks` again.